Where prompts are processed changes when an Azure-hosted Microsoft Foundry deployment of Claude Sonnet 5, Sonnet 5.5, Sonnet 5.6, Opus 4.8, Opus 5 or Opus 5.5 is replaced with Claude Opus 5.6. The reason is that Foundry offers Claude Opus 5.6 hosted only on Anthropic. Making the switch takes two steps: create a deployment of the new model, then put the deployment's name in requests as the model ID.